**Thin or empty search results in a locked-down cloud environment**

An agent whose searches come back sparse may be losing results to its network settings. Starting October 7, 2026, a Claude Managed Agents cloud environment with `limited` networking dropped `web_search` results from unmatched hosts, and an empty host list meant no search result and no `web_fetch` page. The settings `allow_mcp_servers` and `allow_package_managers` contribute no hosts to either web tool. The list that decides what gets through is `allowed_hosts`.